Step OC-4 of the `tres-wallets-upload` skill, part of the TRES Finance plugin for Claude Code, is the validation step of its on-chain flow. It tells Claude to run every check on the wallets a user supplies, to collect errors row by row, and not to abort early. Three required-field checks apply to each row. `name` must be a non-empty string, and so must `identifier`, the field that holds the wallet address. `parentPlatform`, the network, must be a valid value of the `ParentPlatform` enum as read from the live TRES schema.